The person who handles IT at a small import business keeps a simple inventory of tools and the addresses they talk to. The finance lead has asked to add a Claude plugin for economic data, so there is a blank cell to fill: which host does it connect to?

For FXMacroData, a plugin in the Claude marketplace, the address is on the listing. The plugin includes one listed connector, named Fxmacrodata, which is the part that links Claude to the service, and it connects to this host:

```
mcp.fxmacrodata.com
```

That hostname goes in the inventory. The names are easy to confuse, so the entry is worth writing carefully: FXMacroData is the plugin, Fxmacrodata with one capital letter is the connector, and lowercase fxmacrodata is one of the plugin's skills.